Categorizing before grinding is the rule for a plateau in `/claude-api hillclimb`, the loop that tunes a Claude-powered app against a fixed eval. One round makes no content edit and instead sorts the remaining failures into root-cause buckets. The count for each bucket is written to `vN/change.md`, the file in round N's directory that normally records the content diff. The user hears how many of the remaining failures are not artifact gaps (facts missing from the tuned content) and what each cluster needs. Work is then dispatched bucket by bucket.